High risk sits at the top of the results after a review of agent sessions finishes in self-hosted Claude Managed Agents, and there is a row for each risk and agent. Expect a wait of up to several minutes before a check ends. Until then, the console's **Risk detection** page displays the status **Check running**.